"Notify Anthropic and investigate" is a three-step part of responding to a compromised MCP tunnel in Claude Enterprise:

1. Contact your Anthropic account team, and mention any revoke that failed.
2. Rotate the OAuth tokens and secrets issued by each server that the tunnel routes to, counting any authorization server.
3. Look through the logs saved from the tunnel stack and your MCP servers' logs for unrecognized activity.